**Seeing an expiring login and the manual permission mode in Claude Code**

Background sessions can be interrupted when a login lapses, so Claude Code version 2.1.203 (July 7, 2026) started giving advance notice through a warning that the login is about to expire, leaving time to re-authenticate. That version also kept the active permission mode visible at all times by marking manual permission mode in the footer, using a grey ⏸ badge.